**Dropping a manual encoding step**

An engineer at a freight company tests delivery-note extraction from the terminal. Before each request, his script runs a separate encoder over the scanned file and splices the long result into the request body.

With Anthropic's `ant` CLI for the Claude API, that step is unnecessary. An `@file` reference is a string beginning with `@` in a stdin body or a structured flag value, which `ant` replaces with the named file's contents. When the file is binary, `ant` base64-encodes it automatically, so a document source can simply name the path:

```yaml
source: {type: base64, media_type: application/pdf, data: "@./note.pdf"}
```

If he wants to decide the encoding himself, two prefixes force it. Starting the reference with `@file://` loads the file as text, and starting it with `@data://` loads it as base64.